A legal operations manager notices that one of two new files in a dispute folder has a confidentiality banner. She asks whether the letter going to the other side should have one as well.

The bannered file is the post-send checklist written by the `/demand-draft` skill in Anthropic's litigation-legal plugin, from the claude-for-legal GitHub repository:

```
~/.claude/plugins/config/claude-for-legal/litigation-legal/demand-letters/[slug]/checklist.md
```

`[slug]` names the demand's folder. The checklist has four parts: pre-send, send mechanics, after send and the materiality call. It is internal, so it carries the work-product header set in the plugin config, which differs by role.

The letter is an external deliverable. The version sent to the counterparty must not include the `PRIVILEGED & CONFIDENTIAL — ATTORNEY WORK PRODUCT` header, so the answer to her question is no.